An engineer maintains a website-building assistant in Python. Before every request, a helper estimates the conversation's size and, past a hard-coded number, makes a separate summarizing call. He would rather state the number once and let the server act on it.

Threshold compaction in the Claude Messages API does that: when input tokens reach the configured value, the API writes a summary partway through the ordinary request. The feature is in beta, so the call goes through `client.beta.messages.create` with `compact-2026-01-12` in `betas`. The threshold lives in the `trigger` object of the `compact_20260112` edit. This example uses Claude Opus 5.6 and spells out the default of 150,000 input tokens:

```python
client = anthropic.Anthropic()
messages = [{"role": "user", "content": "Help me build a website"}]
response = client.beta.messages.create(
    betas=["compact-2026-01-12"],
    model="claude-opus-5-6",
    max_tokens=16000,
    messages=messages,
    context_management={
        "edits": [
            {
                "type": "compact_20260112",
                "trigger": {"type": "input_tokens", "value": 150000},
            }
        ]
    },
)
```